**A closed connection doesn't mean a finished job**

A video-transcoding dashboard marks a job as done whenever its live feed from the agent ends. After an upgrade from 0.16.0, jobs with one very slow step appear complete while the output file is still missing.

Self-hosted Claude Managed Agents releases after 0.16.0 began closing event streams after 10 minutes without an event. The client gets no error, and the turn might still be running, so the end of a stream says nothing about the state of the work.

The lasting fix is in the client: reconnect when the stream closes, and list past events to pick up anything that was missed. Until the dashboard does that, the operator can raise `limits.event_stream_idle_timeout` so that quiet streams stay open longer.